Server handling of Client ID Metadata Documents in Model Context Protocol (MCP) proposal SEP-991 (created 2025-07-07) begins with detection: a client_id formatted as a URL signals that the client hosts a JSON metadata document there. The server SHOULD fetch that document. Two checks are then mandatory. The server MUST validate that the fetched document contains a matching client_id, and it MUST validate that redirect URIs match those listed in the document. SEP-991 is a Final, historical record, and the current MCP specification is the authority on requirements.